Should the downloader inspect each file ID before using it? A developer at a landscape-design studio raised the question in code review. The tool collects planting plans that Claude produced in staff chats, reading each chat message's `generated_files` array from the Compliance API, and a teammate had proposed branching on the ID's prefix.

No branch is needed. The Claude Platform release notes of December 28, 2026 reported that the Compliance API's generated-file download endpoint and its metadata endpoint accept every ID in a chat message's `generated_files` array. That includes IDs starting with `claude_file_`, which a bug had caused both endpoints to reject with a 400 error until December 11, 2026. Integrations that send these IDs to the file endpoints don't need to change, so the studio's tool can keep passing each ID along for both metadata and download.